A user looking for an unfinished Claude Cowork task after the separate "Chat" and "Cowork" options disappear will find it in Recents, listed beside ordinary chats, and can open it and continue. Projects, connectors, skills, artifacts, files, and settings come along too, and neither the "Code" tab nor the model picker changes place. That carryover is part of an account's move to the new, merged Claude experience. One exception applies on Enterprise: continuing a task that ran on the user's computer requires Cowork on for both the role and the organization, and otherwise the task is read-only.